If usage in Claude Code rises after Claude starts delegating, the extra requests are a likely reason: each delegated worker makes its own, and they draw on the usage your main conversation draws on. Delegation can also take longer than working where you are, since a newly started worker must collect context you already had. Nor does it improve the quality of reasoning, because by default the same model or a smaller one does the task. These are the trade-offs of subagents, whose benefits are parallel work and an independent look.